**`docker build` for the Agent Proxy image**

This `docker build` command, run in the Dockerfile's folder, builds the example image for Claude Code's self-hosted Agent Proxy (public beta) from the `latest` release channel:

```bash
docker build --pull --no-cache --platform linux/amd64 \
  --build-arg CLAUDE_CODE_VERSION="$(curl -fsSL https://downloads.claude.ai/claude-code-releases/latest)" \
  -t <your-registry>/agent-proxy:latest .
```

Replace `<your-registry>` with your image registry. Arm nodes need `linux/arm64` here and `linux-arm64` in the Dockerfile's download URL. Next, run `docker push` and copy the `sha256:` digest from the last line of its output, for use in the Kubernetes Deployment manifest.